Every week, an agent built for a wind-energy consultancy compiles a regional briefing from planning reports, turbine spec sheets and local news. It does all the reading in one loop, carries every tool itself, and fills its context window halfway through.

A multiagent session in Claude Managed Agents (beta) suits this job. One coordinator agent delegates to other agents, and each of those works in its own thread, an isolated conversation with a fresh context window. Three kinds of work fit well:

- research across several sources in parallel;
- reading a large amount of material, since only each subagent's report returns to the coordinator;
- specialists with narrow prompts and small tool sets, in place of one agent that holds every tool.

To set it up, the developer adds the top-level `multiagent` field, with type `multiagent_20261001`, to the coordinator in `agents.create()`. A small single-step task remains a poor fit.